# Taking over the loop in TypeScript changes one line

A film festival's Node service has Claude check submission pages in a browser. It began on the SDK's tool runner, but the team now wants to make each request itself, and someone asks whether the `tools` line can be copied across unchanged.

In TypeScript it can't. With the browser toolset (beta in Anthropic's Python and TypeScript SDKs), the tool runner accepts the driver instance itself, while a manual loop passes `browser.toJSON()`:

```typescript
// Tool runner
client.beta.messages.toolRunner({
  model: "claude-opus-5-6", max_tokens: 1024, tools: [browser], messages
});

// Manual loop
await client.beta.messages.create({
  model: "claude-opus-5-6", max_tokens: 1024, tools: [browser.toJSON()], messages
});
```

The manual loop answers each call with `browser.toolResult(call)`. It must stop running calls at the first failure and answer the turn's later calls without executing them. Python makes no such distinction: `tools=[browser]` serves both the runner and `client.beta.messages.create`.